No chart and no financial table from earlier work may be left out of the final initiation report under the initiating-coverage skill: all Task 4 charts go in, as does each table from the Task 2 model and Task 3 valuation. Task 1's Company 101 text (6-8K words) is pasted in word for word. New writing includes 1,500-2,000 words on Bull/Base/Bear scenarios with specific parameters and 2,000-3,000 words on projection assumptions, product by product. Claude receives these instructions in Task 5, Report Assembly, in the anthropics/financial-services repository.